**Q: Do the API errors that Claude Code exports over OpenTelemetry still quote parts of the conversation? Mine look shorter than they used to.**

That depends on your settings. An API error can quote text from the conversation, and Claude Code 2.1.359, released January 5, 2027, changed OpenTelemetry API errors to leave that quoted text out.

There is one exception: if your settings record prompts, replies and tool content, the quoted text is kept. If they don't, the errors arrive without the conversation text they would have quoted, which could explain why yours look shorter since the update.